**Refreshing participant state after a mute or video change**

Participants in a Zoom Video SDK web session mute, unmute and change their video, and the app needs a cue to look at their states again. The re-check itself is a call to `client.getAllUser()`, whose participant objects include fields such as `muted` and `bVideoOn`. According to the partner-built Zoom plugin's Video SDK Web reference, that call goes inside a handler for the event that signals these state updates, which is named `user-updated`.

```javascript
client.on('user-updated', (payload) => {
  const users = client.getAllUser();
});
```